A logistics company calls Claude through Amazon Bedrock. One service answers dispatcher questions, and a separate retry worker resends anything that was refused, using its own credentials. The engineer wants to know whether the worker can claim the cache discount that the first service's refusal earned.

That discount comes from fallback credit, a Claude Platform beta (header `fallback-credit-2026-07-01`) in which a refusal can carry a token for the retry to redeem. On Amazon Bedrock, including bedrock-runtime, the token is bound to your caller identity, because the platform has no workspaces. The same rule holds on Claude Models on Google Cloud (Google managed).

The engineer should therefore have the retry sent with the same credentials as the refused request, so that the caller redeeming the token is the caller it is bound to.